**Was it the change or the infrastructure?**

A score drop after editing a Claude-powered app does not always reflect the edit. When a round of the `/claude-api hillclimb` loop ran with far more timeouts, retries or served-model mismatches than the baseline did, its score cannot fairly be placed beside the others. The remedy for a grossly different error profile is to void the round and rerun it. The evidence for that call is kept per round in `errors.jsonl`.